**What's the worst case if a retry job replays an old refresh token a few minutes later?**

You lose the customer's link. Under Linked billing (Claude Platform OAuth, in beta), every refresh swaps out the refresh token that was sent. If that replaced token reaches `auth.claude.com` more than 30 seconds after the swap, the request gets `invalid_grant` and the connection ends. The connection is the record that ties the customer's Claude organization to one of your user profiles.

All of the connection's tokens are revoked, so the newer pair you stored stops working too. The customer shows as **Unlinked**, and nothing can bill them until they link again. A generic queue that replays failed jobs minutes later is therefore unsafe for refreshes that might already have been processed.